A math curriculum coordinator has agreed on one narrow focus for a short check. She asks what happens if the research lists many student mistakes for the standard, or hardly any that fit her focus.

The k12-check-for-understanding skill (anthropics/k12-teacher-skills) handles both cases when the Learning Commons Knowledge Graph connector is available. From the results of `find_misconceptions_for_standard`, it has Claude prioritize the 3–5 errors most relevant to the confirmed learning component, the granular target chosen for the check, rather than to the standard as a whole. If fewer than three are relevant, Claude is told to fill the remaining slots from its own knowledge, with one warning: "never manufacture a documented error." Each error is recorded as either a prerequisite gap or an on-grade confusion.